Async tools in Claude Managed Agents change what an agent does while its tool calls are open. On a session that has them, the agent can keep working and can answer your messages while calls run. On a session without them, the agent does nothing else until its tool calls have results. The feature is decided at creation: a Managed Agents session has async tools only if it was created with them.